From a terminal, one curl command with three headers shows the Managed Agents (beta) deployments on the Claude API. With an API key stored in `ANTHROPIC_API_KEY`, authenticate using `Authorization: Bearer`, add the version `2026-10-21` and the beta name `managed-agents-2026-04-01`, and request `/v1/deployments` on `api.anthropic.com`. That GET request is the List Deployments operation.

```bash
curl https://api.anthropic.com/v1/deployments \
    -H "Authorization: Bearer $ANTHROPIC_API_KEY" \
    -H 'anthropic-version: 2026-10-21' \
    -H 'anthropic-beta: managed-agents-2026-04-01'
```